**I adopted the session tool runner for Claude Managed Agents in Go and figured I could delete my streaming loop. Isn't the runner a full replacement?**

It isn't, so keep the loop. The Go SDK's session tool runner (beta, from `client.Beta.Sessions.Events.NewToolRunner`) executes allowed custom tool calls and sends their results, but it sends no tool confirmations and shows you none of the agent's messages. Run it beside your own event loop and split the work. Your loop displays messages and keeps its `ask` branch, the code that sends an allow or deny confirmation when a tool call is paused for your decision (`EvaluatedPermission` equals `anthropic.BetaManagedAgentsAgentEvaluatedPermissionAsk`). What the loop gives up is execution: after confirming a call, it leaves running the tool to the runner.